# Design note: a configuration sync job for Claude Managed Agents

**Goal.** A team keeps agent settings in a repository and wants a job that pushes edits to Claude Managed Agents (beta) through Update Agent, `POST /v1/agents/{agent_id}`.

**Decision 1: send only changed fields.** The endpoint requires no body parameter and preserves any configuration field that is omitted. The job therefore drops unchanged fields from the body entirely. It does not fill them with null or empty placeholders, since those values clear or reset several fields.

**Decision 2: send replaced fields whole.** For `tools`, `mcp_servers`, `skills`, `multiagent` and `execution_identity`, the submitted value takes the place of the old one with no merging. When one entry in such a field changes, the job sends the entire field. `metadata` gets separate handling because it is a patch.

**Decision 3: validate MCP servers together with tools.** Before sending `mcp_servers`, the list of MCP (Model Context Protocol) servers, the job checks three rules: there are at most 20 servers, their names are unique, and each is referenced by an `mcp_toolset` in the tools the agent will have after the update. The API rejects unreferenced servers, so the job includes a new server's toolset in `tools` in the same request. To remove all servers, it sends an empty array or null.

**Decision 4: make identity resets explicit.** `execution_identity` sets the execution principal for runs of the agent. Deleting it from the repository would only cause an omission, which preserves the current principal. The job restores the default by sending null or this body:

```json
{"execution_identity": {"type": "service_account"}}
```